# How to Work Through the `00-warmup` Breakout

These steps cover the warmup exercise in Anthropic's `agent-sdk-workshop` repository, a workshop on the Claude Agent SDK whose agent code is in Python. The exercise assumes that you know the workshop's guided demo, which presents a company-briefing agent in stages, because you will compare each run against Stages 1 to 3 of that demo.

**1. Run the starting configuration.** Launch the breakout with this command, and use the same command for every re-run below:

```bash
./workshop breakout 00-warmup
```

Tools, subagents and memory are all on in the starting config, so this first run should feel like Stage 3 of the guided demo.

**2. Take memory away.** `TOOL_CATEGORIES` is the list of tool categories that the agent receives. Delete the `"memory"` entry from it and run the breakout again. The behavior to look for is that of Stage 2.

**3. Take the sub-agents away.** `SUBAGENTS` holds the sub-agents picked for the agent. Continuing from step 2, empty it out and re-run. This time the agent is meant to remind you of Stage 1.

**4. Write your own prompt.** `SYSTEM_PROMPT` is the agent's system prompt, and in the warmup you are free to rewrite it. The guided demo kept its prompt locked inside `agent.py`, so this step gives you a control that the demo did not offer.

Steps 1 to 3 walk backwards through the guided demo's stages, from 3 to 2 to 1, by removing one part at a time.